**Q: If I have Claude in Chrome go through tomorrow's calendar, won't I just get my agenda repeated back in time order? I can read that myself.**

The result is sorted differently. When you ask the Claude in Chrome extension to prepare you for tomorrow, it reviews each meeting and returns a prep summary organized by what needs attention. One group might hold external meetings that need prep, with context such as an email thread where the client asked about API rate limits, or a deck you haven't opened. Another might list meetings with missing logistics, each with a suggested fix such as an available room or a Meet link found in an email thread. A third can show the meetings that are ready to go with no action needed.